The renovation of a concert hall is finished, and the builder's developer wants the project's Slack channel gone from Claude's records. She never switched Claude on for that channel, yet the request fails.

In the Claude Tag API (beta, Claude Enterprise organizations only), a removal returns `400` with `slack_channel_enabled` and removes nothing when Claude is on by the channel's own setting or by an inherited one. A plain read shows stored values only, so an inherited setting appears as `null` in the JSON. In Python:

```python
client = anthropic.Anthropic()

channel = client.beta.organization.claude_tag.slack_channels.retrieve(
    "slch_011CZkZmRt4vNq8sHbYw2KdX"
)

print(channel.settings.enabled)
```

The fix is to turn Claude off on the channel itself, not on its workspace, and then send the removal again. Organizations with a restricted compliance configuration, such as zero data retention, are the exception: they can't turn Claude off through the API, and their removals go through while Claude is on.